**Decision guide: errors and warnings in Step 4 of the clinical-trial-protocol skill**

Step 4 (operations and statistics) of the clinical-trial-protocol skill, from Anthropic's anthropics/life-sciences repository, treats missing prerequisites differently from a failed calculation.

**Is Step 3 unfinished?** When `step_3_status` shows that Step 3 is not completed, the skill displays an error that begins:

```
Error: Step 3 must be completed first.
Current status: step_3_status = [status]
```

Complete Step 3, then return.

**Is an earlier section file absent?** Both prior outputs must exist, and the error names them:

```
Error: Required protocol section files not found.
Expected:
  - waypoints/02_protocol_foundation.md (Phase 2 output)
  - waypoints/03_protocol_intervention.md (Phase 3 output)
```

The message then asks that Phases 2 and 3 be completed before Phase 4.

**Did the sample size calculation fail?** This case produces a warning, and protocol generation continues. The skill falls back to a pattern-based approach, taking its enrollment target from the similar trials found in Phase 1, the earlier research phase. The warning carries this line:

```
⚠️  IMPORTANT: Sample size requires biostatistician review and validation.
```

**Can the step be finalized?** The skill's quality checks accept either of two outcomes: a calculation that completed successfully, or the fallback accompanied by a disclaimer. A separate check requires the protocol's sample size section to use the actual values from the calculation JSON file.